**Reading up on Claude Managed Agents before I try it. Where does it stand on zero data retention?**

Claude Managed Agents, which is in beta, is not eligible for zero data retention (ZDR). There is a single exception: self-hosted Managed Agents under Legacy ZDR. Both parts of that exception have to apply, self-hosting and Legacy ZDR.

It helps to know how sessions work. A session, where the agent runs and calls its tools, is a stateful resource, and its transcript persists until you delete it. The status covers the `/v1/agents`, `/v1/sessions` and `/v1/environments` endpoints. HIPAA is tracked separately, and Managed Agents is not eligible for that either, across all of its sub-features.